A backend developer at a publishing startup wrote a parser that matches records of Anthropic staff access to the company's own request logs. His code assumes that every record points at a message and throws an error on anything else.

That assumption is too narrow for the `anthropic_access` activity, which the Compliance API returns from `GET /v1/compliance/activities` when an Anthropic employee accessed customer data. Its `resource_details` object identifies the resource with two fields: `type`, the kind of resource, and `id`, the identifier as the organization knows it.

```json
"resource_details": {"type": "message", "id": "msg_01HX..."}
```

Here "message" means a Messages API request. His parser needs two changes. Some records do not name a resource, so `resource_details` can be missing or null. More kinds of resource will also be added, so clients should accept any `type` value instead of rejecting unfamiliar ones.